**A `.spec.replicas` conflict while switching an environment**

The self-hosted Claude Managed Agents migration to Agent Sandbox `v1beta1` on GKE must not go past step 3 until the sandbox chart has upgraded successfully. That step deletes the warm pools, runs `helm upgrade` on the chart, and restarts the deployments. One failure has a set remedy: when a conflict on `.spec.replicas` is the sole error, run the step again and give `helm upgrade` the extra flag `--force-conflicts`.